**Does the Anthropic Java SDK throw away response fields it doesn't recognize?**

*I assumed that a typed client silently drops anything outside its model classes, so I was about to parse Claude API responses by hand to get at a property that isn't documented.*

Hand parsing isn't necessary for that. The Anthropic Java SDK's types describe the documented Claude API, yet the SDK still gives you a way to reach response properties outside that documented shape. Call the `_additionalProperties()` method to access them. Note the leading underscore in the name, and that this method is for the response side. Going the other direction, when you want to send something undocumented in a request, the methods are `putAdditionalHeader`, `putAdditionalQueryParam` and `putAdditionalBodyProperty`.